Tomasz reviews a teammate's C++ code and sees a small function hand back zero in several places. He wonders whether zero is a participant or a signal that nothing was found.

The function is `getSharingUserId()`, a helper from the Windows share capture example for the Zoom Meeting SDK in the partner-built Zoom plugin (Anthropic's knowledge-work-plugins repository). It returns the first sharing user through `GetItem(0)`. Zero means there is nobody to subscribe to, and it comes back in three cases: the share controller is missing, the list is null, or no one is sharing. The example's callers test for 0 before subscribing.

```cpp
unsigned int getSharingUserId() {
    if (!g_shareController) return 0;

    IList<unsigned int>* sharingUsers = g_shareController->GetViewableSharingUserList();

    if (!sharingUsers || sharingUsers->GetCount() == 0) {
        std::cout << "No one is sharing" << std::endl;
        return 0;
    }

    unsigned int userId = sharingUsers->GetItem(0);
    return userId;
}
```